Does learning both the topic and the mood of a customer comment take separate requests to Claude? It does not have to. If the JSON schema attached to a request declares fields for category, confidence score, tags and sentiment, a single response can fill in every one of them. Claude Platform's example for classifying feedback does exactly this with `claude-opus-5-6`, using structured outputs, the feature that keeps Claude's reply in line with the supplied schema.